**Caller identity as the owner of a refusal token**

On two platforms, the identity of the caller is what a Claude refusal's token is tied to: Amazon Bedrock (bedrock-runtime included) and Claude Models on Google Cloud (Google managed). The reason is that neither has workspaces. The token belongs to fallback credit, a beta feature on both. The same beta is also available through the Claude API, Claude Platform on AWS, Claude Models on Google Cloud (Anthropic managed) and Microsoft Foundry.